**Question:** Slightly worried here. We have an older key from the Claude Console that reads every organization under our parent, and we aren't enrolled in Centralized Management. Does that key lose its reach?

**Answer:** It keeps it. Existing keys from claude.ai or the Claude Console that already work across all organizations under a parent organization retain that access.

The requirement concerns creating such a key. For a new cross-organization key, the parent organization must be enrolled in Centralized Management and include a Claude Enterprise organization. Keep this in mind before you replace the old key: without both conditions, you would need to create a separate key in each organization, and a key that you create in claude.ai covers only its own organization.